**The response is a `Message`, but my history slice wants `MessageParam`. Am I supposed to copy each content block over by hand?**

No copying is needed. The Claude Go SDK (`github.com/anthropics/anthropic-sdk-go/v2`) has `resp.ToParam()`, which turns the `Message` returned by `client.Messages.New` into a `MessageParam` with a single call. Timing matters as well: in a manual tool-use loop, where your code runs the tools and sends back the results, append the assistant response right after it arrives and before you process any tool calls. The user message carrying your tool results then follows it in the history.

```go
if err != nil {
    log.Fatal(err)
}
messages = append(messages, resp.ToParam()) // before handling tool calls
```